On whose behalf an app calls Zoom APIs determines which app type to choose. Acting for users points to a General App, configured with Admin or User OAuth. A backend that calls APIs for the developer's own account points to Server-to-Server OAuth. Both recommendations appear in the decision guide that the Zoom plugin for Claude includes in its App Types reference.